# Pre-launch checklist for a Claude Managed Agents integration

Work through these items before shipping an application built on Claude Managed Agents (beta). They all follow from the two core objects: the Agent, a persisted configuration, and the Session, a run that references an existing agent.

1. **Count the calls.** `POST /v1/agents` should happen once. `POST /v1/sessions` should happen on every run, and each session must refer to an agent that was created beforehand.

2. **Check where the configuration sits.** `model`, `system`, `tools`, `mcp_servers` and `skills` are fields of `agents.create()`. Search the code for `model`, `system` or `tools` passed as top-level fields of `sessions.create()` and move them to the agent. When one session needs different values, override the agent configuration for that session.

3. **Confirm that two values were saved.** Keep both `agent.id` and `agent.version`. Later sessions reuse the ID, and the pair fills in `{type: "agent", id, version}`, the reference that pins a session to an exact version.

4. **Name the place where the ID persists.** There are two accepted answers. One is a version-controlled agent file synced with the `ant apply` CLI command, which records the ID in `claude-lock.json`. The other is a guarded setup script that writes the returned ID to a config file, an environment variable or a secrets manager.

5. **Read the hot path from top to bottom.** It should load the stored ID and call `sessions.create()`. If `agents.create()` shows up there, move it to a setup script or put it inside a guard such as `if agent_id is None:`.